Reviewers at an engineering firm want each item flagged in a structural report to point to the building code section it was checked against. Their codebase already has two functions, `lookup_building_code` and `search_building_code`. A compliance review agent built with the Claude SDK's tool runner, which is in beta, can use thin wrappers around those functions as its tools, and it then cites specific code sections in every finding it writes. In TypeScript, each function gets a short definition through `betaZodTool()`, with its own Zod schema (Zod 3.25.0 or later). The lookup wrapper looks like this, and `search_building_code` gets a matching one:

```typescript
import { betaZodTool } from "@anthropic-ai/sdk/helpers/beta/zod";
import { z } from "zod";

const lookupTool = betaZodTool({
  name: "lookup_building_code",
  description: "Look up a specific building code section by its identifier. Returns the full text of that code section.",
  inputSchema: z.object({
    section: z.string().describe("The building code section to look up"),
  }),
  run: async ({ section }) => lookup_building_code(section),
});
```

Both wrappers go in the `tools` array of `client.beta.messages.toolRunner()`.